**Worked example: one request through the tool search tool**

Consider a Claude API request to `claude-opus-5-6` that asks, "What is the weather in San Francisco?" The `tools` array holds the Regex search tool, `tool_search_tool_regex_20251119`, plus two tools named `get_weather` and `search_files`. Both of these are marked `defer_loading: true`, which means they are held back until discovered.

**Starting context.** The model begins with the search tool only. Non-deferred tools would also be present, but this request has no others. Leaving the search tool non-deferred satisfies the rule that at least one tool must load up front.

**The search.** Because this is the Regex variant, the model builds a pattern such as `"weather"`. Had the request used the BM25 variant, `tool_search_tool_bm25_20251119`, the query would have been ordinary language. The lookup is not restricted to tool names. Descriptions, argument names and argument descriptions are searched as well, and here "weather" appears both in the name `get_weather` and in its description, "Get the weather at a specific location".

**The results.** The API performs the search and returns each match as a `tool_reference` block. The default is a maximum of 5 matches, and the model can supply a `limit` in its search input to change that. Without any work from the application, the API expands the references into full definitions.

**The call.** The model now picks `get_weather` and calls it. The response closes with `stop_reason: "tool_use"`, after which the application executes the tool and replies with a `tool_result`.